**An authentication error appears mid-session and the run carries on**

A Claude Managed Agents (beta) session can emit an authentication or downstream error and then keep going. One cause is an invalid secret in an attached vault, the platform's credential store. Nothing flagged the problem when the secret was stored, because credentials are kept as provided with no check at that point. The session itself is not halted by the error, so a session that is still running may have hit one. This behavior follows from the rule that vault credentials are not validated until session runtime.